Farid's MCP server for a construction firm's site reports sits behind Azure App Service Authentication and is used from Claude as a connector. Microsoft Entra ID now issues tokens, but his server turns them away. He has been pasting IDs into a list of permitted client apps with no effect.

He is editing the wrong list. When a server validates the token audience (the `aud` claim, which says whom a token is for), the setting to change is **Allowed token audiences**, not **Allowed client applications**. Farid adds the API app's Application (client) ID and its `api://` URI there, so that the server accepts tokens issued for the API. If the API's app registration issues v1.0 tokens, he also adds the MCP server URL, because `aud` can then be that URL.